# Message types in the Claude Agent SDK for Python

Calling `query()` in the Python Agent SDK (`claude-agent-sdk`) returns an async iterator of `Message` values. `Message` is a union of seven types: `UserMessage`, `AssistantMessage`, `SystemMessage`, `ResultMessage`, `StreamEvent`, `RateLimitEvent` and `ConversationResetMessage`. Three of them are described here.

**User input.** A `UserMessage` is a dataclass whose one required field, `content`, holds either a string or a list of `ContentBlock` items. Four more fields default to `None`. The `uuid` field identifies the message uniquely. When the message is a tool result response, `parent_tool_use_id` carries the tool use ID. Tool result data sits in `tool_use_result`, which the SDK hands over exactly as the Claude Code CLI produced it. The fourth, `origin`, is a `MessageOrigin` recording the message's provenance. It is filled in on injected turns, such as task notifications and peer messages, and stays `None` when the CLI did not attribute the message. This field needs Python Agent SDK 0.2.137 or later.

**Assistant output.** An `AssistantMessage` requires two fields: `content`, a list of `ContentBlock` items, and `model`, the model that generated the response. Its optional fields, each `None` by default, are `parent_tool_use_id`, `error`, `usage`, `message_id`, `stop_reason`, `session_id` and `uuid`. The `usage` dict reports tokens per step and has the same keys as `ResultMessage.usage`.

**System metadata.** A `SystemMessage` has just two fields:

```python
@dataclass
class SystemMessage:
    subtype: str
    data: dict[str, Any]
```

This class also receives every message subtype that lacks a dataclass of its own, so a handler looks at `subtype` to learn what arrived and finds the metadata in `data`.